The finance lead at an online auction house asks what the bidding assistant pays when Claude declines a question and a second model answers it. The assistant's requests set `speed: "fast"`, which asks for fast mode, and they use server-side fallback, where the Claude API retries a refused request on another model.

A fallback attempt runs and is billed at fast speed when two conditions hold: the request sets `speed: "fast"`, and the auction house has fast mode on that fallback model. If either is missing, or the model's fast mode rate limit has been reached, the attempt runs at standard speed.

The developer can change this for one model by putting `speed` on its fallback entry, which overrides the rule. For instance, `"speed": "standard"` holds that model to standard speed even when the request itself asks for fast.